**Q: So I turned on thinking for Claude Sonnet 5.5, and I do get thinking blocks back, but `block.thinking` prints as blank every time. Did I break something?**

Nothing is broken. The `display` field of the Claude API's `thinking` parameter defaults to `"omitted"` on Claude Sonnet 5.5, and that setting returns thinking blocks with empty thinking text. To read the reasoning, set `display` to `"summarized"`. In the Python SDK, pass this argument in your request:

```python
thinking={"type": "adaptive", "display": "summarized"}
```

Then print the text:

```python
for block in response.content:
    if block.type == "thinking":
        print(block.thinking)
```

What you get is a summary of the reasoning rather than the full text. If you use tools, pass the thinking blocks back unchanged, with their signatures, when you send tool results.